How long should a Claude support chatbot take to resolve a customer's inquiry? No set number of minutes or seconds applies, since resolution time differs widely depending on how complex the issue is. The benchmark is a comparison with people: generally, the chatbot should resolve inquiries in less time on average than human agents do. This measure of business impact is called average handle time, abbreviated AHT.